Shop Pay and the Shopify connector are two different things. The Shopify connector lets Claude work in your Shopify store, for example to manage products and orders. Shop Pay is Shopify's wallet, and its job is to pay for purchases you approve in Claude Duet, a research preview for Pro and Max plans in the US. Each is connected separately, and you can use either one without the other.